Dataset size and domain specificity, inference performance, and customization are factors to consider when selecting an embeddings provider to use alongside Claude. The first refers to how large the model's training dataset is and how relevant it is to your domain; larger or more domain-specific data generally produces better in-domain embeddings. Inference performance covers embedding lookup speed and end-to-end latency, which matter particularly in large-scale production deployments. Customization means options for continued training on private data or specialization for very specific domains, and it can improve performance on unique vocabularies.